**Forwarding a browser upload from the backend to Zoom**

A file uploaded from a browser and passed on by a backend to Zoom Scribe for transcription should not travel as a JSON `data:` URI wrapper. The Scribe 5-Minute Preflight Runbook, a checklist in the Zoom plugin for Claude from the anthropics/knowledge-work-plugins repository, includes this point in its list of quick probes. For that backend-to-Zoom hop, the format it calls for is `multipart/form-data`.